**Q: Quick check on the Anthropic Terraform provider: can I skip the trace settings entirely when I create a telemetry destination and still have a valid configuration?**

A: Yes. The `traces` argument of `anthropic_telemetry_destination` is optional. It holds the settings for the traces that the destination receives, and if you leave it out, every setting takes its default. The documented example omits it:

```terraform
resource "anthropic_telemetry_destination" "example_telemetry_destination" {
  endpoint_url = "https://gateway.example.com"
  workspaces   = { all = {} }
}
```

One reason to include `traces` is a collector that takes traces on another path than the `/v1/traces` that the API appends, in which case you also set `traces.endpoint_url`.